"Claude on Google Cloud" is a Claude Academy course of 66 lessons and 9 quizzes, lasting 8.5 hours, on working with Anthropic models through Google Cloud's Agent Platform. "Claude with Amazon Bedrock" has 65 lessons and 8 quizzes, lasts 8 hours, and covers integrating and deploying Claude through Amazon Bedrock on AWS. Tool use, retrieval-augmented generation (RAG) and agents appear in both courses.